At a regional home-repair company, Efosa Le oversees three groups that all live in monday.com: sales keeps leads in the CRM, the service desk logs repair calls, and marketing plans its seasonal campaigns. He wonders whether one Claude Cowork plugin can reach all three or whether each group would need something different.

The monday.com plugin for Claude Cowork covers the range he has in mind. Its listing says it manages boards, items, docs and forms, and that it does so across work management, CRM, dev, service and campaigns. Efosa's sales leads, repair calls and campaign plans all fall inside those areas, so the same plugin applies to each. He works with it by asking Claude Cowork in plain language about whichever board, item, doc or form he needs.